**Q: New to this. How does Launch Radar know what our legal team considers risky, and what if we never tell it?**

Launch Radar, a template in anthropics/claude-for-legal, relies on a risk calibration file. Its `risk-classifier` worker reads the calibration from `../../product-legal/CLAUDE.md`. You can populate that file by running `/product-legal:cold-start-interview`, or you can hand-author a CLAUDE.md with "Usually blocks / Usually requires work / Usually FYI" tables. Either route should be finished before the first scan. Without a calibration, the classifier falls back to keyword triggers only, and the Launch Radar README describes that fallback as noisy.